Whether a user wants only background research on similar trials or a complete protocol is settled at the very start of a session. A welcome message offers a numbered selection, where 1 is Research Only, 2 is Full Protocol and 3 is Exit, and Claude is told to wait for the answer before executing a mode. These are the first two implementation requirements of the clinical-trial-protocol skill in the anthropics/healthcare repository on GitHub.